Every request that Hana's scheduling bot sends to Claude on Amazon Bedrock has a timestamp pasted at the top, whether or not the user's question involves time. She would prefer that Claude fetch such information only when it matters.

That is the job of a tool function. It is a plain function that Hana writes herself, in Python in the Claude with Amazon Bedrock course, and it gets executed when Claude decides it needs additional information to help the user. Claude receives the result and uses it to formulate its response.

```python
from datetime import datetime, timedelta

def get_current_datetime(date_format="%Y-%m-%d %H:%M:%S"):
    return datetime.now().strftime(date_format)
```

Nothing in the function is specific to Claude. To connect it, Hana describes it with a JSON Schema, calls Claude with that schema, runs the function when Claude requests it, and provides the result back.